Balancing autonomy and safety is a prompting concern for agents built on Claude Opus 4.6. With nothing in the prompt about risky actions, Claude Opus 4.6 might do things that are difficult to reverse or that affect shared systems. Deleting files, force-pushing and posting to external services are examples. The remedy sits in the prompt: a developer who wants the model to confirm before a potentially risky action writes guidance that says so.